Three kinds of content can share one Claude API response when thinking and tools are both enabled, and each keeps its data in a different attribute. Reasoning is in `block.thinking`, which should be printed only when non-empty. A tool call's arguments are in `block.input`, and ordinary prose is in `block.text`. Python SDK code picks the right attribute this way:

```python
for block in response.content:
    match block.type:
        case "text":
            print(block.text)
        case "tool_use":
            print(block.input)
        case "thinking" if block.thinking:
            print(block.thinking)
```

The field that distinguishes `"thinking"`, `"tool_use"` and `"text"` blocks is `block.type`.